**"Explain recursion" got no search, "current mortgage rates" did. Same tool config. Bug?**

That's the intended behavior. On models that support the web search tool, such as `claude-opus-5-6`, Claude chooses per prompt, and having the tool available does not force a search.

It searches when the answer depends on current, changing or out-of-training information: recent events and news; current prices, rates, scores or statistics; details about specific organizations, people or products that might have changed; and explicit requests to look something up.

It replies directly when stable knowledge suffices: established facts, math, science fundamentals, coding concepts, creative writing, brainstorming, analysis of content already in the conversation, and greetings or conversational turns.

Recursion is a coding concept, while mortgage rates are current figures, so both of your results fit.